A systems administrator at a school district is cautious about new software on staff PCs. He dislikes tools that pull in long chains of extra packages, and he prefers to read the code of anything he installs. A teacher has asked for a way to let Claude operate a Windows machine, and he wants to know what he would be taking on.

The marketplace listing for Windows-MCP speaks to both concerns under the heading "Lightweight & Open-Source." It describes the project as having minimal dependencies, meaning few other packages that it needs in order to run. Its full source code is available under the MIT license. The administrator can therefore read the complete Windows-MCP code before deciding, and he can compare the listing's claim of being lightweight with what he finds there.